**Why did my Claude Code token usage jump when I tried agent teams?**

*I set up an agent team for a refactor and burned through far more tokens than a normal session. I thought it was all one conversation?*

It isn't one conversation. An agent team in Claude Code spawns multiple Claude Code instances, called teammates, and every one of them has its own context window. Your token usage therefore grows along two axes: the number of teammates that are active, and the length of time each of them keeps running. Adding a teammate raises the total, and so does letting an existing one work longer. Agent teams use approximately 7x more tokens than standard sessions when teammates run in plan mode, since each teammate is a separate Claude instance holding its own context.